**Q: Can I watch a Claude Managed Agents session and approve things from my terminal?**

You can, with the ant CLI. Version 1.32.0 added this command, as Anthropic announced on September 10, 2026:

```
ant beta:sessions connect
```

It follows a Claude Managed Agents session live from the terminal. While connected, you can send messages to the session and allow or deny tool calls that are waiting. Calls can end up waiting under the auto permission policy, where the server evaluates each agent or MCP tool call and runs it, denies it, or pauses for your approval. The command gives you a way to answer those paused calls from the command line.